**Briefing: Four Limits of the `demand-received` Skill**

*For in-house counsel using the litigation-legal plugin from Anthropic's claude-for-legal repository*

The `demand-received` skill has Claude triage an inbound demand letter: extract its fields, cross-check the matter portfolio, assess merit, and present response options. The skill also names four things that it does not do, and each one leaves work with a lawyer or another skill.

**Cited law is flagged, not validated.** The skill marks citations so that the user can run them through a citator, which verifies that an authority is good law, or check them with outside counsel. Its stated reason is: "Inventing legal analysis on inbound demands is malpractice exposure."

**No response goes out.** The skill's work ends at the triage decision. Drafts of a response are written in a separate skill, `demand-draft`.

**Merit is not settled.** The triage carries a rating of substantial, debatable, weak or frivolous, and the skill describes that rating as a read for triage. A formal merit opinion lives with outside counsel or with more thorough analysis.

**The choice to open a matter belongs to the user.** The skill surfaces a recommendation on whether the demand should become a matter in the portfolio, and the user makes the decision.

After a triage, then, counsel still has to check the flagged authorities, decide whether a matter is opened, obtain a formal merit opinion if one is wanted, and turn to `demand-draft` for the text of any reply.